**Lookup table: from a requirement to an agent field in Claude Managed Agents**

An agent object, created at `/v1/agents`, stores the configuration that sessions reuse. It has nine fields, and this table starts from what you want and names the field that holds it.

| You want to | Field | Type | Required |
|---|---|---|---|
| Give the agent a human-readable label | `name` | string | Yes |
| Choose the Claude model | `model` | string or object | Yes |
| Set the system prompt | `system` | string | No |
| Describe the agent | `description` | string | No |
| Attach your own key-value pairs | `metadata` | object | No |
| Provide the agent toolset, MCP toolset or custom tools | `tools` | array | No |
| Connect to MCP servers | `mcp_servers` | array | No |
| Reference skills | `skills` | array | No |
| Configure subagents, dynamic workflows or the advisor | `multiagent` | object | No |

Several rows are easy to confuse.

MCP appears in two places. The connections to MCP servers are listed in `mcp_servers`, while the MCP toolset is an entry in `tools`, next to the agent toolset and any custom tools.

Three fields hold text, and each has its own job: `name` labels the agent, `description` describes it, and `system` carries the system prompt. Data of your own, such as an owning team, fits in `metadata`, whose keys and values are arbitrary.

`skills` has a ceiling: one agent can hold at most 500 skill references.

The advisor is configured in `multiagent`, together with subagents and dynamic workflows.

Because just `name` and `model` are mandatory, a valid agent can omit the other seven fields entirely.